A data engineer at a health insurer keeps seeing "(local mode)" after product names in internal memos about the company's HIPAA configuration on Claude Enterprise. She works in a terminal most days, opens Claude Desktop for other tasks, and can't tell which of her sessions the label describes.

In the HIPAA configuration, "(local mode)" means a local session, as opposed to a session that runs in the cloud. Local sessions run in one of three places: Claude Code in the terminal, Claude Code in the Code tab of Claude Desktop, or Cowork in Claude Desktop. Her Claude Code terminal sessions fit the first, and her Code tab and Cowork sessions in Claude Desktop fit the other two, provided they run locally. The Claude Code extensions for VS Code and JetBrains aren't part of (local mode), so sessions started there don't carry the label.